**Editing a user profile with a gcloud access token**

An access token printed by `gcloud auth application-default print-access-token` can authorize a change to a user profile, the record of an entity that a platform serves. The token is sent as a bearer value, next to the version header `anthropic-version: 2026-10-21`, to a project-scoped URL on `claude.googleapis.com`. This is the Google Cloud (Anthropic managed) form of Claude's beta Update User Profile call, used below to replace a profile's name.

```bash
curl https://claude.googleapis.com/v1/projects/$ANTHROPIC_GOOGLE_CLOUD_PROJECT/locations/global/claudeOrganization/invoke/v1/user_profiles/$USER_PROFILE_ID \
    -H "Authorization: Bearer $(gcloud auth application-default print-access-token)" \
    -H 'anthropic-version: 2026-10-21' \
    -H 'Content-Type: application/json' \
    -d '{"name": "Example User"}'
```